Because the history of a demand letter's versions is a useful record in itself, a letter that has already gone out should keep its file unchanged. When such a letter needs revising, for example to make a supplemental demand, the new work begins in `draft-v2.docx` and the sent draft is never overwritten. This instruction comes from the README for the `demand-letters/` folder of the litigation-legal plugin in Anthropic's claude-for-legal repository.